Someone who wants to know how this month's expenses compare with last month's, or which customer payments arrived during a given quarter, can put the question to Claude in chat once their accounting data is connected. Invoices, quotes and orders are open to the same kind of question, for whatever period the user picks, including side-by-side comparisons of periods. This is the "Get answers from your data" feature described in the Claude marketplace listing for the Zoho Books plugin.